**Automatic caching and ineligible last blocks**

Automatic caching, the Claude API feature enabled by a top-level `cache_control` field on models and platforms that support it, aims its cache breakpoint at the end of the request. When the final block is not an eligible cache target, the system walks backward through the prompt and uses the nearest block that is eligible. If the walk finds no eligible block, caching is skipped for that request. The backward walk is silent, so the breakpoint can sit earlier than the final block without any error to announce it.